**Linking Google Cloud for the Cyber Verification Program**

Google Cloud linking in Anthropic's Verification Portal is part of applying to the Cyber Verification Program (CVP) with a cloud account. After selecting "Link account" on the Linked accounts page and choosing Google Cloud, the applicant enters the project ID, not the project number. The setup step is to run the `gcloud` command that the portal shows. The applicant then selects "I've granted access" and "Verify."